Before lunch, Tomasz asked Claude Code to render a product video through his studio's MCP server. When he came back, it was still waiting. The render machine had frozen, but his tool kept checking on it and reporting progress every 30 seconds.

Claude Code's idle timeout limits only how long a tool goes without a progress update, not its total running time. If the work never finishes, the updates keep coming and Claude Code could wait for hours. A tool that reports progress while waiting therefore needs its own maximum wait. With the MCP Python SDK:

```python
import asyncio
from mcp.server.mcpserver import Context

@mcp.tool()
async def render_video(project: str, ctx: Context) -> str:
    """Render a video project."""
    await start_render(project)
    seconds = 0
    while not await render_finished():
        if seconds >= 1200:  # the maximum Tomasz chose
            return "The render did not finish within 20 minutes."
        await asyncio.sleep(30)
        seconds += 30
        await ctx.report_progress(seconds)
    return "The render is finished."
```

The two render helpers are his own code.